**After my worker restarts, which endpoint returns the workflow runs for a Claude Managed Agents session? Can't find one.**

None exists: Claude Managed Agents (beta) has no endpoint that lists workflow runs, the background executions of programs the agent writes to run many agents. Reopening the event stream won't fill the gap either, since a new connection delivers only events emitted after it opened. Rebuild the state by listing the session's past events. Apply a `types` filter (`types[]` in curl, `--type` in the CLI) with one entry per event type, such as `workflow_run.created` and `workflow_run.status_ended`. The list is paginated, so pass each response's `next_page` as `page` on the following request, and stop when `next_page` is `null` (`None` in Python) or missing.